After a Model Context Protocol (MCP) server subprocess dies unexpectedly, requests that were still pending are gone, and `subscriptions/listen` streams that were active have to be set up again. Recovery starts with a new process: restarting the server is what the client SHOULD do, and since MCP is stateless, the lost requests can be sent again to the replacement. These are the unexpected termination rules for the stdio transport in specification version 2026-07-28.